# Briefing: type names for four browser tools in the beta Messages API

The Claude Platform's beta Messages API defines a family of types for each tool in its browser toolset. This briefing covers `read_network`, `read_page`, `right_click` and `screenshot`.

**Config overrides.** Every one of the four tools has its own object of config overrides:

- `read_network` uses `BetaBrowserReadNetworkConfig`.
- `read_page` uses `BetaBrowserReadPageConfig`.
- `right_click` uses `BetaBrowserRightClickConfig`.
- `screenshot` uses `BetaBrowserScreenshotConfig`.

**Inputs.** A separate type describes what a call to the tool carries. For `right_click` it is `BetaBrowserRightClickInput`, and the action it describes is a right-click either at a viewport coordinate or on an element given by reference.

**Tool use blocks.** A tool use block represents one call to a tool. `BetaBrowserRightClickToolUseBlock` and `BetaBrowserScreenshotToolUseBlock` are two examples. Across all four tools, the block has `type: "tool_use"`, an `input` object, `toolset_name: "browser"` and a `name` that is the tool's own name. Its `id` is a string limited by the pattern `^[a-zA-Z0-9_-]+$`, which admits letters, digits, underscores and hyphens. A screenshot call with an illustrative `id` looks like this:

```json
{
  "type": "tool_use",
  "id": "shot_01",
  "input": {},
  "name": "screenshot",
  "toolset_name": "browser"
}
```

**Who made the call.** The blocks may also include `caller`, an optional field of type `BetaToolUseCaller`. It distinguishes a call that the model invoked directly from one that a server tool invoked on the model's behalf.